One malformed test case threw an exception near the end of an eval for a Claude-powered customs form helper, and every graded answer vanished with the process. The script had been holding its results in memory for a single write at the finish. An eval run can take minutes to hours, so the `/claude-api hillclimb` workflow, which reruns an eval after each change to the app, expects incremental writes instead. `results.jsonl` has one line per case per rep (a repeated run of that case), and the runner appends each line as soon as that case completes:

```json
{ "prompt_id": "case_17", "rep": 0, "grade": {"pass": 1}, "model": "claude-opus-5-6" }
```

With that change, a crash leaves all finished work on disk in the variant's folder, such as `baseline/results.jsonl` or `v1/results.jsonl`.